Usage from an attested iOS or macOS app is charged to exactly one workspace, and that assignment is made once. An admin registering the app for App Attest, which authenticates on-device calls to the Claude API, can't move the resulting app integration to a different workspace afterward. One kind of workspace is ruled out from the start: App Attest fails to work wherever Anthropic Human Review is turned off. The choice is made in the **Workspace** dropdown menu while creating the integration in the Claude Console.